**A tour of the screen: the Chat SDK × Claude Managed Agents quickstart, element by element**

Suppose a developer has set up the quickstart in `managed-agents/chat-sdk` (anthropics/claude-quickstarts repository), run `npm run dev`, and opened `http://localhost:3000`. The app is a research analyst backed by Claude Managed Agents, and each visible element has code behind it.

*The page.* The chat page comes from the `web/` directory. It is written in React with `useChat`, includes the sidebar and the activity feed, and is bundled by esbuild. Edits to `web/` apply on browser reload.

*The sidebar.* Its data source is `src/sessions.ts`, which lists, creates and replays sessions. A session is the server-side record that Managed Agents keeps for one conversation. The app's server stores nothing: the `useChat` conversation ID is a Managed Agents session ID, and an old transcript replays from that session's event log.

*The activity feed.* The developer asks for a brief on some topic, and a live feed shows the tool calls the analyst makes. On the server, `src/activity.ts` performs the fan-out, meaning it delivers the activity of a turn to the live subscribers, and it does so in-process.

*The card and the trace.* A "brief ready" card is defined as JSX in `src/card.tsx`, along with its web fallback. Each turn's tool calls also stay in the transcript as a collapsible trace. The formats for both cards and traces are shared through `src/brief.ts`, which defines what the server writes and what the page renders.